Analysts at a market research agency attach spreadsheets and reports to their Claude conversations all day. Noor, who maintains the agency's server that approves or rejects prompts, wants that server to examine those uploads before they are stored, and she has not configured anything for this yet.

Her server is part of inference hooks, the generally available Enterprise feature in which Claude sends prompts to an organization-hosted server for an allow or deny answer. On Enterprise plans, the same server can also check files that users upload to Claude before the files are stored. These file checks are off by default, so having inference hooks running does not enable them. Noor needs them set up separately, and Owners and Primary Owners are the roles that manage inference hooks.